**Q: What controls did Thomson Reuters put around Cowork?**

According to CTO Joel Hron, Thomson Reuters approached Cowork, Anthropic's product that lets Claude complete tasks autonomously, the way it approaches any significant capability: "structured evaluation, limited rollout, and clear governance expectations." In his interview with Anthropic he named three guardrails. The first is least-privilege access, meaning only the access a task needs, through approved connectors. The second is strong data handling standards, and the third is human validation for consequential outputs. Thomson Reuters also maintains an active partnership with Anthropic, providing enterprise feedback and collaborating on readiness for environments like its own. Hron said, "Governance is not an afterthought. It is part of adoption."